**`Sforce-Limit-Info` and `Sforce-Locator`**

`Sforce-Limit-Info` is a Salesforce REST API header that reports the rolling 24-hour API call budget. Its value shows calls used against the maximum:

```
api-usage=<used>/<max>
```

`Sforce-Locator` is a different header that carries the continuation token for bulk query results, and it paginates the CSV download from `GET /jobs/query/{jobId}/results`. Both headers are documented in the salesforce-api skill reference of the salesforce plugin in the claude-tag-plugins repository.